**Q: Before I commit a weekend to it, I'd love to know what I'm supposed to walk away with. What does the Bedrock Edition of Anthropic's Prompt Engineering Interactive Tutorial say I'll be able to do?**

The Bedrock Edition, found in the anthropics/courses GitHub repository, states four goals for people who complete it:

- Master the basic structure of a good prompt.
- Recognize common failure modes and learn the '80/20' techniques to address them.
- Understand Claude's strengths and weaknesses.
- Build strong prompts from scratch for common use cases.

These are the outcomes that Anthropic's README lists under "After completing this course, you will be able to". The first goal matches the title of Chapter 1, Basic Prompt Structure.